**Q: My team is all-in on Azure. Is Claude in Microsoft Foundry still some kind of early preview, or can we build real production stuff on it?**

It is not a preview. Claude, Anthropic's family of AI models, is generally available in Microsoft Foundry. Anthropic says customers can use it there to build production applications and enterprise agents. The setup relies on the Azure authentication, billing and governance that a customer already has, so a team working in Azure keeps its existing ecosystem when it adds Claude. Usage is listed on the customer's Azure invoice, and deployment goes through familiar Azure tools and workflows.